**Q: Retired encryption key in Claude's beta Google data controls. I need to leave it working for a while, correct?**

That's right. A `BetaGoogleManagedRetiredKey` is an encryption key that a region has retired, and you must keep the key usable until the time in its `expires_at` field. Retirement by a region therefore doesn't end your responsibility for the key right away. The object is part of the beta Claude API's Google-managed data controls, where the `cmek` control handles a user profile's customer-managed encryption keys for Claude on Google Cloud's Agent Platform. Retired storage buckets carry an `expires_at` requirement of their own, described by `BetaGoogleManagedRetiredBucket`.